**Our project template still sets `claude-opus-5-5` as the general-purpose default. Is that the current recommendation?**

It's one version behind. Claude Opus 5.5 (`claude-opus-5-5`) is the previous Opus model. The recommended default for most work on the Claude API, including complex agentic coding, is Claude Opus 5.6, with the ID `claude-opus-5-6`.

One condition comes with the update: Claude Opus 5.6 requires 30-day data retention, which Claude Opus 5.5 doesn't. Some organizations qualify to use Opus 5.6 with zero data retention (ZDR) instead. Organizations with a ZDR arrangement or on a cloud platform should check the model-specific data retention requirements first, because the Claude API returns a 400 error when a configuration doesn't meet them.